**Adding, editing and deleting comments in Zoom IQ**

Changing the comments on a Zoom IQ conversation involves APIs to add, edit or delete a comment, each listed in current and [Deprecated] versions. The classic OAuth scopes reference in the partner-built Zoom plugin for Claude leaves those out of `iq_comment:read` and `iq_comment:read:admin`, which list nothing beyond Get conversation comments. Adding, editing, deleting and also getting comments are all associated with `iq_comment:write` and `iq_comment:write:admin`.